# Decision guide: four forks in the QuickDesign UGC video pipeline

The UGC video pipeline in the QuickDesign skill, part of the quickdesign plugin in anthropics/claude-plugins-community, produces talking-avatar videos from Seedance 2.0 segments. Several of its steps depend on the job at hand.

**Does the video feature a product?** This sets the resolution of reference images edited with nano-banana-2.
- No, it is talking-head, selfie or lifestyle footage: use the default `--resolution 2K`, about 24 credits per edit.
- Yes, and its label, texture or detail matters: use `--resolution 4K`, about 48 credits.
- 1K costs about 12 credits, but the skill says it gives Seedance 2.0 no headroom for clean 1080p output.

**Is there more than one segment?** If so, Claude must stop once Segment 1 has rendered and wait for visual approval, even in auto mode. Segment 1's audio is locked into all later segments, so an error in voice, avatar identity, pronunciation or framing would multiply the wasted spend by N. A single-segment plan skips the stop.

**Does audio need extracting?** The same count decides. Multi-segment videos require it for voice continuity, and single-segment videos omit it. The command is `quickdesign video extract-audio <seg1.mp4> -o <seg1-audio.mp3>`, with a raw fallback:

```bash
ffmpeg -y -i <seg1.mp4> -vn -acodec libmp3lame -q:a 2 <seg1-audio.mp3>
```

**Do all segments share one resolution?** Normally each is 1080×1920, 24fps, H.264 with AAC audio, and a mux-only join loses no quality. Use `quickdesign video concat <seg1.mp4> <seg2.mp4> <segN.mp4> -o <final.mp4>` or:

```bash
ffmpeg -y -f concat -safe 0 -i /tmp/concat.txt -c copy <final.mp4>
```

When one segment differs, such as a 720p fallback after a credit shortage, switch to the `concat` filter and re-encode.